`classes`, `use_in_commerce` and `agent_managed` are asset fields in the register of the `/ip-legal:portfolio` skill in Anthropic's claude-for-legal repository. The first holds Nice classes for trademarks, CPC/IPC classes for patents and null otherwise. The second applies only to trademarks and drives the §8 Declaration of Use analysis. The third is true when a foreign associate or outside counsel manages the asset.

```yaml
    classes: ["9", "42"]      # Nice classes for TM; CPC/IPC for patents; null otherwise
    use_in_commerce: true     # TM only — drives §8 analysis
    agent_managed: false      # true for foreign associate / outside counsel managed
```